**When a local HTTP hook can't be reached**

Suppose an HTTP hook lives on localhost, skips your proxy, and turns out to be unreachable. In Claude Code 2.1.359 (January 5, 2027), that failure began producing a warning, and the place to look for it is standard error (stderr). The release added this behavior for runs of Claude Code started with the `-p` flag, that is, `claude -p`.